# A pairing session on a rejected computer use tool

Two engineers looked at a failing desktop automation job that called Claude Opus 5.5 on the Claude API. The job declared the computer use tool with the type `computer_20251124`.

**Priya:** The response is a 400 `invalid_request_error`, and it opens like this:

```text
'claude-opus-5-5' does not support tool types: computer_20251124.
```

**Tomás:** We send the beta header for that version. Shouldn't that cover it?

**Priya:** No. The header has no effect on whether a model accepts a version. A version the model refuses comes back as a 400 with or without it.

**Tomás:** How do we find out what it will take?

**Priya:** Read further into the message. After `Did you mean one of`, the API lists the types this model accepts. The same message format appears for any Anthropic-defined tool type a model doesn't support, so the habit is useful beyond computer use.

**Tomás:** And the fix?

**Priya:** There are two routes. If the model supports the computer use toolset, we change the type to `computer_toolset_20260801`. That toolset takes the place of `computer_20251124` and also of the older `computer_20250124`. The other route is an earlier tool version listed for our model and platform, though there may not be one.

**Tomás:** So with the toolset it's a one-line change.

**Priya:** The type swap comes first, but it isn't the whole job. Migrating from `computer_20251124` involves further changes, and we need to make those before we call this done.

They copied the accepted types from the error into the ticket and scheduled the migration work.